**Someone told me RocketReach in Claude can tell you if an email address is actually deliverable before you send to it. Is that true?**

That's correct. The RocketReach connector for Claude can check whether an email address is verified and can receive mail. RocketReach's Claude marketplace listing gives this as a use of its own, alongside finding a person's email address and phone number, and the connector's tool list includes one named `email_verify`. If you have an address for a prospect or a candidate, you can have it checked within the Claude conversation before you write to that person.